**When the Mobile simulators toggle takes effect**

The **Mobile simulators** toggle, which an Owner on a Team or Enterprise plan may see under **Organization settings > Claude Code**, doesn't reach a running app instantly. After the Owner turns it off, members can quit and reopen Claude Desktop to apply the change right away. For a member who doesn't reopen the app, Claude's simulator tools turn off the next time Claude Desktop checks for the change, which happens about once an hour. The toggle governs the iOS Simulator pane, a public beta in Claude Code Desktop on macOS.